Consultant Elif sets up Claude Code sign-in for three clients, each with a different identity provider (IdP). All three restrict logins by email domain, and all three logs show `id_token missing email claim`.

Claude apps gateway raises this error when `allowed_email_domains` is set and the id_token, the IdP's identity token, carries no `email`. The fix is to make the IdP emit it:

- **Okta:** add `email` to a custom authorization server's ID-token claims.
- **Microsoft Entra:** add `email` as an optional claim on the app registration.
- **PingFederate:** enable an OpenID Connect Policy that emits `email`.

Some IdPs serve `email` from the userinfo endpoint but won't put it in the id_token, and the Okta org authorization server is one of them. For such a client, Elif changes the gateway instead, setting `oidc.userinfo_fallback: true` in `gateway.yaml`.